Tracking outcome evaluation iteration by iteration is possible without polling in Claude Managed Agents: when evaluation completes for one iteration, the beta webhook `session.outcome_evaluation_ended` is sent. An application that mirrors session details such as the name or configuration needs a different subscription. A change to those properties triggers `session.updated`, after which a `GET` call retrieves the current values.